**Q: Our connector passed review and is now live in the Claude directory. I assumed passing review meant we'd be marked Verified, so why does it say Community?**

Publication and verification are not the same thing. A connector that gets published in the Claude directory carries the **Community** label by default, so what you're seeing is the normal starting state for a newly published listing, and it doesn't indicate a mistake in your submission. The **Verified** label isn't applied just because a connector was published. A listing becomes Verified through connector verification, so look into that process if you want the label to change from Community.